**Enrolling enough participants to cover losses**

Loss to follow-up, withdrawals and missing data are the reasons a protocol raises its enrollment above the calculated sample size. Each arm's N is divided by one minus the expected dropout rate, a figure that is typically 15% and rests on rates seen in similar trials:

```
Adjusted N = N / (1 - dropout rate)
```

This step is called "Adjustment for Dropout" and is the third paragraph of protocol Section 9.2, Sample Size Determination, in the clinical-trial-protocol skill from Anthropic's anthropics/life-sciences repository.